An engineer on a recipe-recommendation app signed in as an admin and exported a token, yet her script for managing the Claude Console organization keeps authenticating with her everyday key. The shell still has `ANTHROPIC_API_KEY` set.

That variable takes precedence. As long as `ANTHROPIC_API_KEY` is set, both the SDK and the `ant` CLI use the key and leave the token unused. To work with an `org:admin` token, the short-lived credential for managing the organization, she removes the key variable first:

```bash
unset ANTHROPIC_API_KEY
export ANTHROPIC_AUTH_TOKEN=$(ant auth print-credentials \
  --profile admin --access-token)
```

From then on, every call that the SDK or the CLI makes in this shell sends the exported token. Which CLI profile is active makes no difference there.